**Verifying, merging and rating raw findings**

Raw bug reports need three kinds of cleanup: each must be checked against the real code with the line cited, entries sharing a root cause must be merged, and severity must be set. The Claude Cookbook vulnerability detection agent bases severity on whether a bug is reachable across the trust boundaries listed in its threat model. All of this happens in a new Python Claude Agent SDK call that reads the code again:

```python
query(prompt=TRIAGE_PROMPT, options=triage_options)
```

`TRIAGE_PROMPT` contains the threat model and raw findings, and `triage_options` allows `Read` and `Grep`. This call is the pipeline's triage step.